Teams that track their work in Linear, Asana or Atlassian (Jira/Confluence) will find an MCP server for each included in the design plugin from Anthropic's knowledge-work-plugins repository; an MCP server is the connector that links a tool to the plugin. Shortcut and ClickUp are named as other options and are not among the included servers. The connector category covering all of these products is project tracker, written in plugin files as `~~project tracker`.